**The baseline as both results**

The baseline in a measured latency search is the Claude API workload's current setup, and it runs in every pass over the eval. The search names two results: the best configuration at no more than today's cost per task, and the best within the cost limit. The baseline can take both places. In that case the search's finding is stated as "no changes recommended".